**Do I need an enum for the model and a content-block object for the prompt?**

*With typed SDKs I expect to wrap everything. I'm sending one line of text to Claude from C#.*

Plain strings work for both. The minimal non-beta request in the Anthropic C# SDK sets three properties on `MessageCreateParams`. `Model` takes the string `"claude-opus-5-6"`, `MaxTokens` is `1024`, and `Messages` uses collection syntax around a `UserMessageParam` whose `Content` is a string.

```csharp
using System;
using Anthropic;
using Anthropic.Models.Messages;

AnthropicClient client = new();

var message = await client.Messages.Create(new MessageCreateParams
{
    Model = "claude-opus-5-6",
    MaxTokens = 1024,
    Messages = [ new UserMessageParam { Content = "Hello, Claude" } ],
});

Console.WriteLine(message);
```

The object goes to `await client.Messages.Create(...)`. This compiles as the `Program.cs` of a console project that references the `Anthropic` package.